**Q: My UserPromptSubmit hook prints `{"additionalContext": "..."}` and Claude never seems to see it. No errors either. Help?**

The field is in the wrong place. Claude Code silently ignores `additionalContext` at the top level of the JSON, which explains the lack of an error. It has to be nested inside `hookSpecificOutput`.

A `UserPromptSubmit` hook runs when a prompt is submitted, before Claude processes it, and `hookSpecificOutput.additionalContext` injects text into Claude's context. This output adds the branch state to every prompt:

```json
{
  "hookSpecificOutput": {
    "hookEventName": "UserPromptSubmit",
    "additionalContext": "Current branch: release-42. Deploy freeze until Friday."
  }
}
```

Print the object to stdout and exit 0.